**What does `@Service` do on `WeatherService` in the Spring AI MCP weather server, and how do its tools reach the MCP server?**

In the Spring AI Java Model Context Protocol (MCP) weather server, `WeatherService` holds the `@Tool` methods, and its `@Service` annotation auto-registers the class in your application context. The auto-configuration then registers the tools with the MCP server automatically.

```java
@Service
public class WeatherService {
    @Tool(description = "Get weather alerts for a US state")
    public String getAlerts(String state) {
        // Returns active alerts
    }
}
```

The boot application also declares a bean that converts the `@Tool` methods into callbacks used by the MCP server:

```java
@Bean
public ToolCallbackProvider weatherTools(WeatherService weatherService) {
    return MethodToolCallbackProvider.builder().toolObjects(weatherService).build();
}
```